Composer, Vapi's Claude-powered AI agent, can read call transcripts, diagnose why a call went wrong, and suggest or apply a fix directly. The Vapi case study reported that this compressed hours of debugging into minutes, and that Vapi's solutions engineers stood up customer-specific demo agents in real time during prospect calls. It also recounted a case in which a customer flagged a configuration option that was exposed in Vapi's API but had no UI yet. A team member asked Composer to make the change, and Composer updated the configuration through the underlying API.